Controlling the duration and shape of a many-agent job in Claude Managed Agents (beta) can be done in plain language. A developer might tell a contract-reviewing agent:

```text
In a run, use one agent per contract. Then have a second agent review every contract, not only the ones where the first agent found something, and look for what the first agent missed. Anything that fails the review gets redone and reviewed again.
Give the run a one-hour time limit.
```

Wording like this, placed in the agent's instructions, guides a workflow run, the background execution at the heart of the dynamic workflows feature (unavailable on Amazon Bedrock).